One million output tokens cost five times as much as one million input tokens on Claude Opus 5.6: $20 against $4 at base rates. A workload of 1M input tokens and 1M output tokens comes to $24. Halving that bill to $12 is possible by sending the requests through the Batch API, whose 50% discount covers input and output alike.